**Hi! I tried summarized thinking on two Claude models. On one the summary trickled in live, and on the other it showed up late. Did I misconfigure something?**

Probably not, since timing depends on the model. With `display: "summarized"` on the Claude API, some models stream the summary while Claude is thinking, and others deliver it once the reasoning has ended. Claude Opus 5.6 and Claude Sonnet 5.6 belong to the second group: each block's summary comes after that block's reasoning finishes, and no request setting changes this.

The level of detail differs too. On Claude Opus 4.6, Claude Sonnet 4.6, Claude Opus 4.5, and Claude Haiku 4.5, a summary's opening lines carry more detail than the lines that follow.